For a read-only assistant, or an app where a person should confirm before any state changes, the recommended step is to disable the write or destructive tools of the connected Model Context Protocol (MCP) server. With the beta MCP connector in the Claude Messages API, no `default_config` is needed, since tools start out enabled. The toolset names only the tools to turn off:

```json
{
  "type": "mcp_toolset",
  "mcp_server_name": "google-calendar-mcp",
  "configs": {
    "delete_all_events": {"enabled": false},
    "share_calendar_publicly": {"enabled": false}
  }
}
```

This form of `mcp_toolset` is called a denylist.